`claude update` is the first of four shell commands that fix a git-sourced Claude Code plugin showing version `unknown`. It must bring you to v2.1.302 or later, which clones in a format Claude Code can read the commit from.

```shell
claude update
claude plugin marketplace update my-marketplace
claude plugin update formatter@my-marketplace
claude plugin list
```

The second command refreshes Claude Code's copy of the marketplace (the plugin catalog), which holds the commit for plugins inside that repository. The third rewrites the recorded version. The last should show a `Version:` value such as a 12-character commit ID. Substitute your plugin's `name@marketplace`.